The IT director of a mid-sized insurer finished installing a new assistant weeks ago, yet hardly anyone has changed how they work. Anthropic's guide "Deploying Claude across your organization" names this gap when it turns to Claude Cowork: "Deploying the technology is the easy part; getting an organization to actually use it is much harder." Its answer is a six-month adoption plan. In Month 1, a few champion teams of early adopters evaluate Claude Cowork with pre-built plugins and one or two connected systems. In Months 2-3 they pilot real workflows and write their own skills. In Months 4-6 their work is provisioned to whole departments through an admin-managed plugin marketplace. The director has finished the step that the guide calls easy.